**The Knowledge Work marketplace**

Knowledge Work is an Anthropic-built plugin marketplace that is added by default to a Claude organization on a Team or Enterprise plan. It doesn't have to stay. If it isn't relevant to the organization's teams, an admin goes to Organization settings > Plugins & skills, clicks the "Marketplaces" tab, finds Knowledge Work, clicks the menu button in the upper right corner, and selects "Remove."